**I'm copying our old `managed-settings.json` into the JSON on the Claude Code page of the Enterprise Admin Console. What happens to `requiredMinimumVersion` if I paste it in?**

Claude Code ignores it. The console has no place for `requiredMinimumVersion`, and the same goes for `cleanupPeriodDays` and `allowedProviders`. All three need managed settings on the developer's computer, so an organization that can't give them up keeps managed settings beside the console.

Pasting the whole file is unreliable for a broader reason too: the console's JSON has a list of settings that Claude Code applies, and Claude Code ignores anything else you put there. Compare each key against that list as you move it.